**Where PDF contents arrive when an agent reads a PDF (TypeScript Agent SDK)**

Since Agent SDK v0.3.242, a PDF opened with the `Read` tool reaches Claude within that call's `tool_result` content; earlier versions sent it in a separate `user` message following the tool result. A summary `text` block always comes first. If a `document` block follows the summary, the read returned the `pdf` output. If a series of per-page blocks follows, one for every extracted page, it returned the `parts` output. A page in that series is an `image` block unless Claude Code was unable to render it, in which case a `text` block names the page.